An accountant moving into equity research wants to see how a listed company's reported profit turned into cash over several years, including what it spent on equipment and paid to shareholders.

The "Historical Cash Flow" sheet supplies that view. Claude creates it in Step 1 of Task 2 (Financial Modeling) of the initiating-coverage skill, in Anthropic's anthropics/financial-services repository, extracting all line items for 3-5 years. Operating activities start from net income. The sheet then includes depreciation and amortization, stock-based compensation, changes in working capital (receivables, inventory, payables) and cash from operations. Investing activities cover CapEx (capital expenditures) and acquisitions. Financing activities cover debt issuance and repayment, equity and dividends. The sheet closes with the net change in cash and with beginning and ending cash.

Equipment spending appears under investing activities, and dividends appear under financing activities.